Once `tax-prep`, a skill in Anthropic's small-business plugin, has produced the accountant packet, it treats "cash forecast" as the natural next step, since `cash-flow-snapshot` shows whether the estimated payment clears on its due date. Two nearby options are "close the month" (`/close-month`), which keeps the next quarter's estimate on reconciled numbers, and "build me a report" (`report-builder`), which tracks the tax set-aside over time. Claude is told to offer at most three follow-ups and to skip any the owner already declined in the session.